**A locked Enable Claude Tag in Slack switch: what to do**

The **Enable Claude Tag in Slack** switch at `claude.ai/admin-settings/claude-tag` can be locked by a compliance configuration on the Claude organization, and an Owner can't turn it on then. Start by checking which Claude organization the Slack workspace is paired to. If the workspace is already paired to the intended organization, ask your account team about creating a separate Claude organization without that configuration, and connect the Slack workspace to that organization instead.